An extra model request on a subagent's thread in Claude Managed Agents can come from the server itself. With async tools, a subagent may read what a script produced and then wait, sending the primary thread nothing. The server can respond with a single reminder to reply, which costs that additional request. As for timing, an earlier message from the subagent is possible, but its final reply is delivered only at the end of its turn. This behavior is part of the Managed Agents beta.